**Calls made, yet no connectors used**

A manufacturer's quarterly report shows employees with many connector calls and zero distinct connectors on the same day in early December 2026. Its validation script rejects those rows. The company runs Cowork sessions in the cloud, in Anthropic-managed environments.

The rows should pass validation. For dates before December 14, 2026, the Claude Enterprise Analytics API leaves most connector use in Cowork cloud sessions out of these numbers:

- `distinct_connectors_used_count` in user activity, in `cowork_metrics` and `chat_cowork_unified_metrics.sessions`
- each connector's `distinct_user_count` and `unclassified_call_count` in connector usage

Those dates are not restated. On December 14 these numbers can rise with no change in use, and `read_call_count` and `write_call_count` can fall because some calls move to `unclassified_call_count`. The report should split the quarter at that date and avoid comparing totals across it.